**"Latency pressure" for a Claude agent team: what exactly changes in the prompts?**

One sentence. In the Claude Cookbook recipe "Multi-agent teams under latency pressure and budgets", latency pressure means adding a sentence that says time matters at the end of the task prompt and at the end of every helper's brief, the instructions that a helper receives when it is spawned. That sentence is the only difference from the stock prompts.

It runs alongside the shared team clock, a line such as `[elapsed 252s]` appended to the newest user message before every turn. The purpose is to make the team work faster. The recipe defaults to `claude-fable-5-1`, and the approach has not been fully tested on Claude Opus 5 and earlier models, where the effect may vary.